"Our numbers don't line up with Anthropic's," a developer tells his team after testing Claude models for a podcast's episode-research tool. He had run every model at one effort level, the per-request setting that trades cost for intelligence.

Anthropic's DeepResearch Bench II measurement of November 3, 2026, did not hold effort constant. Claude Sonnet 5.5 ran at `high` and Claude Opus 5.5 at `medium`. Claude Fable 5.1 and Claude Fable 5.2 each ran at `low`, `medium`, and `high`. All of these settings used the Messages API with adaptive thinking.

To follow that setup he should copy those pairings and note two conditions. The three released models ran with the production safety classifiers on. Claude Fable 5.2 was measured before its release, on 46 of the 50 tasks, with the four biology tasks left out.